**Q: Our stack lives in Singapore. I figured every Bedrock region gave Claude the same routing choices. True?**

The choices vary by region. Claude in Amazon Bedrock (the Messages API on `bedrock-mantle`) is available in 27 AWS regions, and all 27 support the global endpoint type, which routes dynamically across all available regions.

Ten regions offer global and nothing else: `af-south-1`, `ap-northeast-2`, `ap-south-1`, `ap-south-2`, `ap-southeast-1`, `ap-southeast-3`, `ca-west-1`, `il-central-1`, `me-central-1` and `sa-east-1`. Singapore is `ap-southeast-1`, so it belongs to that group. It has no geography inference profile (US, EU, JP or AU), and it isn't marked for direct single-region routing.